# How to Set Up Claude Code on Windows with a Claude Enterprise Account

These steps connect Claude Code on a Windows machine to a Claude Enterprise account. They assume that your seat includes Claude Code. On legacy seat-based plans that means a Premium seat. On usage-based plans it means a Chat + Code seat or a Claude Enterprise seat. Standard and Chat seats do not include Claude Code.

**1. Install Claude Code.** Open PowerShell and run:

```powershell
irm https://claude.ai/install.ps1 | iex
```

**2. Start it.** Type the following in your terminal:

```
claude
```

**3. Pick the login method.** Choose "Claude account with subscription".

**4. Authenticate.** Sign in through Enterprise SSO (single sign-on) with your corporate credentials.

**5. Let the seat link itself.** Once authentication succeeds, your seat subscription is linked to Claude Code automatically.

Colleagues on macOS, Linux or WSL follow steps 2 through 5 unchanged, but their installation command is different:

```bash
curl -fsSL https://claude.ai/install.sh | bash
```

## For the administrator

After you share these steps with your users, you can follow their uptake. Navigate to **Analytics > Claude Code** to view usage analytics for Claude Code. Claude Enterprise admins can monitor usage across all surfaces, meaning both Claude.ai and Claude Code, so activity in the coding tool can be watched alongside activity in the chat app.